**A session that ran out of budget is finished for good, isn't it? I was going to ignore those during cleanup on our self-hosted Claude Managed Agents server.**

It isn't finished. A session at its budget can continue its turn as soon as someone raises or removes the budget. You can recognize one by a `stop_reason.type` of `budget_reached` on its newest `session.status_idle` event.

If that turn must never continue, archive the session, which blocks it without a new pause. Archiving is permanent, and the session can lose `/workspace`, so copy the session's files first and archive afterward.